**My script says NotFoundError when I call Claude on Amazon Bedrock. I typed the model as `claude-sonnet-5`, which looks right to me. What's missing?**

The prefix is missing. Model IDs in Claude in Amazon Bedrock start with `anthropic.`, so Claude Sonnet 5 has to be written exactly as `anthropic.claude-sonnet-5`.

In Anthropic's Python SDK, `NotFoundError` means AWS answered with status 404 because it couldn't find something the request named, and the model ID is the thing to check. A corrected call looks like this:

```python
from anthropic import AnthropicBedrockMantle

client = AnthropicBedrockMantle(aws_region="us-east-1")

message = client.messages.create(
    model="anthropic.claude-sonnet-5",
    max_tokens=1024,
    messages=[{"role": "user", "content": "Hello, Claude"}],
)
```